**Q: I wanted to read up on what changed in the Zoom Video SDK for Android, so I went looking in the package for detailed release notes and came up short. Where are they supposed to be?**

Look outside the package. The partner-built Zoom plugin for Claude, in the GitHub repository anthropics/knowledge-work-plugins, covers this in its Android versioning reference, which is based on `zoom-video-sdk-android-2.5.0.zip`. The reference notes that the changelog points to external support portal pages and that it does not give detailed notes inside the package. It lists this point under the heading "Contradictions or drift to watch". To learn what changed, follow the changelog out to those support portal pages instead of searching the unzipped files for a full account.